**Can a link open one of the Claude apps, or do links only work for the claude.ai site? I'm curious about both my computer and my phone.**

A link can open the apps in both cases. Claude Desktop can be opened with a link, and the Claude mobile app can be opened with one too, so the capability covers your computer as well as your phone.

For the names involved, Claude Desktop is one of Anthropic's five interfaces for accessing Claude, and the mobile side consists of Claude for iOS and Claude for Android. The other two interfaces are Chat, located at claude.ai, and the Claude Console / API.